**Q: Got the ID of a spend limit increase request. How do I fetch just that one from the Claude API?**

Send a `GET` to the increase requests path with the ID appended. The Claude API names the path parameter `spend_limit_increase_request_id`:

```
GET /v1/organizations/spend_limit_increase_requests/{spend_limit_increase_request_id}
```

Replace the part in braces with the request's ID, and the endpoint retrieves that single spend limit increase request. The API reference titles this operation "Get Spend Limit Increase Request". It differs from the list call only in the trailing ID: a `GET` on `/v1/organizations/spend_limit_increase_requests` alone lists requests, most recent first. Adding `/approve` or `/deny` after the ID and switching to `POST` gives the endpoints that resolve a pending request.